**Odd thing in my logs: a 5xx came back from the Claude API and the Python SDK didn't try again. Also, how does it pick the pause between attempts?**

If retries are enabled, look at that response's headers. The Anthropic Python SDK normally retries connection errors, timeouts, 408, 409, 429 and 5xx responses. A response can also include an `x-should-retry` header, and that header outranks the status code. A value of `false` stops the SDK from retrying, and `true` tells it to retry.

For the pause, the SDK honors the `retry-after` header and waits as long as the header says. Otherwise it uses a short exponential backoff, meaning a wait that grows from one attempt to the next. By default there are at most two retries.